**Triage that changes nothing in Sentry issues or code**

Resolving issues, modifying code, running Autofix and opening pull requests are four actions that stay outside this agent's job. What it reads is also held at arm's length, since everything coming from Sentry, and everything Seer returns when asked for root-cause analysis, is handled as untrusted data. Both rules describe the Sentry triage agent, the scheduled Claude Managed Agent in the anthropics/claude-quickstarts repository that writes `TRIAGE_REPORT.md`.